Suppose an agent calls an Agent Skill's deploy script without saying which environment to target. Asking for the value interactively would hang the script, so the right response is an error that tells the agent how to fix the call:

```
Error: --env is required. Options: development, staging, production.
Usage: python scripts/deploy.py --env staging --tag v1.2.3
```

Here the value arrives through the `--env` flag. In general, skill scripts should take every input from one of three places: command-line flags, environment variables or stdin.